**A removed cache, a 5xx spike and an automatic rollback**

An insurer's portal panel caches claim status for 60 seconds until a 13:52 release drops the cache to zero. The older system behind the endpoint, claims-core, is limited to 50 requests a second and begins refusing them. The 14:00 reading breaches the 3σ band (mean plus three standard deviations), which starts Claude with only two permitted routes: a pull request or a runbook approved in advance. In this example from Claude Academy's AI-native SDLC playbook, the release's timing leads the agent to trigger `rollback-deploy`, after which it documents the incident in `intent.md`.